Before working on the code of the Anthropic SDK for C#, a contributor needs the required dependencies installed and the SDK built. Two commands, run in order, take care of both jobs in the anthropics/anthropic-sdk-csharp repository on GitHub, according to its contributor guide, CONTRIBUTING.md:

```sh
$ ./scripts/bootstrap
$ ./scripts/build
```

The sequence begins with `./scripts/bootstrap` and ends with `./scripts/build`.